**Tracking spawns, handoffs and reports in a Managed Agents team**

To log who is doing what in a Claude Managed Agents multiagent session (a beta feature), read the session-level stream, which follows the coordinator's primary thread, because coordination events show up nowhere else. A new child agent is announced by `session.thread_created`, a delegated task by `agent.thread_message_sent`, and a returned report by `agent.thread_message_received`. In the Python SDK, with `stream` as the open session stream:

```python
for ev in stream:
    if ev.type == "session.thread_created":
        print("spawned", ev.agent_name, ev.session_thread_id)
    elif ev.type == "agent.thread_message_sent":
        print("task sent to", ev.to_agent_name)
    elif ev.type == "agent.thread_message_received":
        print(ev.from_agent_name, "reported back")
```